**Q: I want Claude Sonnet 5.5 with no up-front thinking, running at `low` for small talk and `high` for the occasional tough turn. Possible in one conversation?**

Only half of it. Skipping up-front thinking on Claude Sonnet 5.5 is done with `thinking: {"type": "between_tools"}`, not `"disabled"`, and it works at `low`, `medium` and `high` effort. In that mode, though, effort can't change mid-conversation: a per-message `output_config.effort` at a different level returns a 400 error. Varying effort by turn requires adaptive thinking. A fixed-level request with the Python SDK looks like this:

```python
import anthropic

client = anthropic.Anthropic()

response = client.messages.create(
    model="claude-sonnet-5-5",
    max_tokens=4096,
    thinking={"type": "between_tools"},
    output_config={"effort": "low"},
    messages=[{"role": "user", "content": "Suggest a name for a hiking club"}],
)
```